Marguerite wrote a tool that looks up passages in a museum's catalogue and has a language model answer visitors' questions from them. When an answer comes out odd, she cannot see what happened inside the tool, and she would like to.

The deepeval-tracing skill, one of three in the DeepEval plugin in the Claude marketplace, addresses this. It instruments an AI application with DeepEval's native tracing so that the application's behavior is visible in Confident AI. It is meant to trigger when a user wants to add DeepEval tracing or `@observe` to applications such as an LLM app, an agent or a RAG pipeline. Her retrieve-then-answer tool is a RAG pipeline.

After adding the plugin to Claude, Marguerite would ask to add DeepEval tracing or `@observe` to her pipeline. Exporting raw OpenTelemetry traces belongs to a different skill, deepeval-otel.